Claude has just returned a variance commentary draft, and Fatima, a senior accountant, is tempted to forward it because it reads well. She should evaluate it before using or sharing it, and the checks have an order. First, she matches the total to the budget-vs-actuals export before reading any explanation; if the two differ, she asks Claude which rows it added up. Second, she compares each figure with the row it cites. Third, she sets each explanation against the reason she already knows. Her request should have asked Claude to cite sources and state assumptions, which lets her trace each point and see where context may be missing. When something is wrong, she says so in the same chat and asks for a correction. Sign-off belongs to Fatima and her reviewer, such as the controller.